**Q: How does the corporate-legal board-minutes skill write up an agenda item that ends in a vote?**

The skill, in Anthropic's claude-for-legal GitHub repository, gives each agenda item its own section. Under the item's title, a sentence names the chair or presenter who presented, reported on or led a discussion of the topic, and a discussion summary follows. If a resolution comes next, the template continues:

```
Upon motion duly made and seconded, the following resolution was adopted [by unanimous vote / by a vote of N for, N against, N abstaining]:
```

The vote is therefore recorded either as unanimous or as counts for, against and abstaining. The resolution text comes last, written in the house language stored in `~/.claude/plugins/config/claude-for-legal/corporate-legal/CLAUDE.md`.